**Q: I assumed everything Gusto lists for the month goes into the close, including the run we haven't processed yet and our overseas freelancers. Is that how it works?**

No on both counts. The month-end-prep skill in Anthropic's Small Business plugin keeps only processed Gusto payrolls. An unprocessed run in the list is "a plan, not a payment," and it belongs to a separate skill, `payroll-prep`. As for the freelancers, the skill notes that Gusto's contractor payments cover US contractors only. It tells Claude to say so in the footnote when the contractor row is non-zero, and to say the figure is absent when the business pays international contractors.